The owner of a bicycle repair chain pays for ads on search, on Meta and on TikTok. He cannot tell which campaigns earn their cost, and he also wants help acting on the answer.

Helena by Enrich Labs, a marketing plugin in the Claude marketplace, covers both needs. For paid advertising it analyzes performance, and it launches, manages and optimizes campaigns on three platforms: Google Ads, Meta and TikTok Ads. According to its listing, launching, managing and optimizing happen when requested.

That condition gives him an order of work. He can first ask for an analysis of his current campaigns, read it, and then request a new launch or an optimization. Helena works through the integrations already connected to his Enrich Labs account.